Handing Claude a problem from within a Slack conversation depends on setup by a Claude organization Owner. After that Owner has done the setup, people in a channel that Claude has been added to can bring Claude in by tagging it and pass it work. An illustration in Anthropic's changelog shows a person named Mila tagging @Claude for a feedback summary, and Claude replying with three top themes. This capability is called Claude Tag in Slack.